**Q: I gave Claude a list of 60 tickers for one financial analysis and it didn't work well. Is there a better way to cover that many companies?**

Yes: split the list. Asking Claude to analyze 50 or more companies at once can produce overwhelming results, or it can cause the analysis to fail entirely. Break the large analysis into smaller groups of 5-10 companies, run each group as its own request, and then combine the results. With 60 tickers, that could mean six groups of ten or twelve groups of five. You still end up covering the whole list, but Claude handles it one group at a time.